**Q: Type strings for clearing and compaction in the Claude API?**

Tool-result clearing uses the edit type `clear_tool_uses_20250919`, and compaction uses `compact_20260112`. Each string is the `"type"` value of an entry in the `"edits"` array of the `context_management` parameter. Clearing drops old tool results while keeping the record that the call happened. Compaction distills the conversation in the current context window into a summary. A Python example with both:

```python
context_management = {
    "edits": [
        {
            "type": "clear_tool_uses_20250919",
            "trigger": {"type": "input_tokens", "value": 200_000},
        },
        {
            "type": "compact_20260112",
            "trigger": {"type": "input_tokens", "value": 180_000},
        },
    ],
}
```

The Claude Cookbook run of March 20, 2026 that used both edits passed `betas=["context-management-2025-06-27", "compact-2026-01-12"]`. The thresholds shown come from that demo and are not production recommendations.